**"Monthly pipeline conversion": win rate and weighted pipeline**

"Monthly pipeline conversion" is the cross-source sample spec in the report-builder skill of Anthropic's Small Business plugin, combining HubSpot and QuickBooks. Two of its metrics are win rate, defined as deals won divided by deals resolved, and weighted pipeline, defined as the sum of deal value times stage probability. Both are drawn from HubSpot.

```
Win rate          =  deals won / deals resolved             [HubSpot]
Weighted pipeline =  sum of (deal value x stage probability) [HubSpot]
```